Which member of a Claude Code agent team is about to go idle? A hook script finds the answer, such as `"researcher"`, in `teammate_name`, part of the input for the `TeammateIdle` event. The same input includes a session-derived value like `"session-a1b2c3d4"` under `team_name`. That second field is deprecated and will be removed in a future release, so scripts that depend on it will lose it. Both fields arrive together with the common input fields.